**Q: Subcommands for the matter-workspace skill in privacy-legal?**

There are five in this skill from Anthropic's claude-for-legal repository. A slug is the short name that identifies a matter.

```
/privacy-legal:matter-workspace new <slug>
/privacy-legal:matter-workspace list
/privacy-legal:matter-workspace switch <slug>
/privacy-legal:matter-workspace close <slug>
/privacy-legal:matter-workspace none
```

`new` creates a matter workspace and runs a short intake. `list` shows the matters with their status and a flag for the active one. `switch` sets the active matter, while `close` archives a matter. Finally, `none` detaches from any active matter so that work happens at practice level only. A slug is needed for `new`, `switch` and `close`, but not for `list` or `none`.